**Pointing Claude Code at existing project docs**

When a project already has documentation that Claude Code should consult, you can name the document in the project's memory file, CLAUDE.md. A single line does the job:

```markdown
Please read if you need more info: @README.md
```

Here `README.md` is the path of the file to be referenced. The syntax that makes it a reference is the @ symbol placed directly before the file path.